`escape_occurred` is a required boolean in the claude-for-manufacturing NCR (nonconformance report) contract, true when containment places parts at or past a customer. Once it is true, `affected_customers` and `escape_detected_at` become required. The `escape_detected_at` timestamp marks when containment first placed parts at or past a customer. It is not `found_at`, which records when the defect was found. It also opens the escape-to-RFQ (request for quote) window of Chain 5, the plugin's chain from supplier escape to alternate source.